**Three jobs for quantitative data, compared**

In the synthesize-research skill of Anthropic's product-management plugin, quantitative data such as usage figures and survey results appears in three tasks, with a different purpose in each.

| Task | What the numbers do |
|---|---|
| Prioritizing interview themes | They show whether a theme affects many users. |
| Building personas | They size each persona segment. |
| Sizing opportunities | They estimate addressable users. |

**Themes.** An interview theme gains importance if usage data shows that many users are affected. The relationship also runs the other way, because qualitative data such as interviews explains quantitative anomalies. In the skill's illustration, interviews trace a retention drop to a confusing onboarding change.

**Personas.** Numbers arrive last here. A persona, a profile of one user group, should come from research data rather than imagination. The skill first identifies clusters of similar behaviors, goals and contexts, then defines distinguishing variables such as company size, technical skill, usage frequency or primary use case, and then writes a profile for each cluster. The fourth step validates the result by asking whether each segment can be sized quantitatively.

**Opportunities.** Addressable users, estimated from product analytics, survey data or market data, is one of four estimates made for each finding or opportunity area. The other three are frequency (daily, weekly, monthly or one-time), severity (blocker, significant friction or minor annoyance) and willingness to pay, which asks whether a fix would drive upgrades, retention or new customer acquisition. The impact score multiplies users affected by frequency and by severity. Impact is only one of four scoring dimensions, alongside evidence strength, strategic alignment with company strategy and product vision, and feasibility, which spans technical feasibility, resource availability and time to impact.